Fixing `scan_invalid_archive`, a `reason` on an `errored` content scan in the Claude Plugins API, takes changed files stored as a new version. One cause is very repetitive content. Another is a pair of file paths that differ only in letter case, Unicode normalization, or trailing dots and spaces, which is solved by renaming one file. Requests that send the `ce-plugins-2026-09-01` beta see this value with hyphens in place of underscores.